An organization taking inventory of which Claude products run without prompts and outputs stored at rest can list the Messages API at `/v1/messages` as eligible and Claude Code as eligible under its two offerings. The Excel product belongs in the other column. As things stand now, zero data retention (ZDR, meaning Legacy ZDR) is unavailable for Claude for Excel.